Chen has a long build running as a background task in a Claude Code chat in VS Code. IT asks everyone to sign in to the company's organization in Anthropic's Enterprise Admin Console, and he does it right away. His open chats restart, and the build never finishes.

This follows a change in Claude Code 2.1.336, dated December 3, 2026. In VS Code, open chats restart after a sign-in to an Enterprise Admin Console organization without waiting for background tasks. A notice names the tasks that stopped.

Chen can read that notice to learn which tasks were cut off, then start the build again in the restarted chat. Next time he has to sign in to the organization, he can let important background work finish first, because the restart will not wait for it.